**Default payment method on a Claude Pro, Max, or Ultra web subscription**

The default payment method is the card that Claude charges for subscription renewals. On a Pro, Max, or Ultra plan purchased on the web, you change it with these steps:

1. Go to Settings > Billing.
2. Click "Update" next to your payment method.
3. Enter the new card details.
4. Click "Update" to save.

The new card takes over as the default, all future renewals are charged to it, and the previous card is no longer billed.